**Strategic value in invention triage**

The `/ip-legal:invention-intake` skill belongs to the ip-legal plugin in Anthropic's claude-for-legal repository. It gives an invention disclosure a first-pass screen in six parts. The sixth screen, strategic value, is where the work becomes company-specific rather than doctrinal: it asks whether the invention aligns with the patent strategy recorded in the practice profile, the description of the practice that the plugin's cold-start interview writes.

Three strategies set the questions. An offensive strategy builds patents to assert them, so the screen asks whether the asset is assert-worthy and whether the competitive landscape is one where the company would want to sue. A narrow patent that is easily designed around has lower offensive value than a broad mechanism claim. A defensive strategy builds patents to protect FTO (freedom to operate), so the question is whether competitors are filing in the technology area, since a defensive filing where nobody files is wasted spend. A licensing or revenue strategy asks whether the invention is licensable, who would pay for it, and under what circumstances.

The screen then places the invention within the product. Core technology is part of the product's differentiation and is worth more than peripheral technology, which is incidental to a side feature.

Industry conditions count as well. The skill's advice for patent-heavy landscapes such as semiconductors and pharmaceuticals is to file early or lose the race. In patent-light landscapes, including many open-source-heavy software segments, a company can sometimes skip patenting entirely and spend the money elsewhere.

One more check compares the technology area with the tech areas of interest listed in the practice profile. An invention outside that list is often declined regardless of doctrine.